An executive should not receive a reply that is too technical, and an engineer should not receive one that is too vague. Likewise, a chat message should run shorter while an email should be fuller. These two requirements, fit to the stakeholder level and length suited to the channel, are checks that Claude verifies ahead of presenting a draft under the /draft-response skill of Anthropic's customer-support plugin.